Ninety days after the signing time is how a board-game retailer's script guesses that a security sign-off has expired, and it treats the last day as valid until evening. Its verdicts keep disagreeing with the real results.

No guessing is needed with the Claude Compliance API's Security posture endpoint. A sign-off, or attestation, is not in effect from 00:00 UTC on its end date, so the end date itself does not count. On an automatic control it is also not in effect while the value that the check reads differs from the one it was saved on, which no timer can detect.

The response has no end date, so the attestation's `state` decides: `in_force` or `null` means in effect, and anything else means not. If the script needs the date for display, an end date that was saved is the `review_date` of the attestation activity.